Before each campaign, a major gifts officer at a museum exports donor records from Raiser's Edge NXT and pastes them into a chat. She looks up foundation financials by hand in another tab.

Claude for nonprofits, on the Team and Enterprise plans, connects to nonprofit platforms through the Model Context Protocol (MCP), an open standard. Three nonprofit connectors are relevant:

- **Blackbaud** links to Raiser's Edge NXT for donor records, gift history, events and personalized communications, replacing her exports.
- **Candid** searches nonprofits and foundations, with detailed profiles, financials and grant data, replacing her manual lookups.
- **Benevity** opens a database of validated nonprofits for cause discovery and research, which helps when she scouts partner organizations.

She can browse these and connect them from Claude's connector directory.